**The `anthropic` crate is in my Rust project, added with a plain `cargo add anthropic`. How do I switch on support for the Anthropic-operated service on Google Cloud?**

Enable the crate's `google-cloud` feature. That Cargo feature turns on support for Claude Models on Google Cloud (Anthropic managed):

```bash
cargo add anthropic --features google-cloud
```

Then construct the client, which is in beta:

```rust
let client = anthropic::platforms::google_cloud::Client::from_env()?;
```

The spelling changes between the two places: the feature is `google-cloud` with a hyphen, while the module is `google_cloud` with an underscore. The trailing `?` passes any construction error up to the caller. This client targets the Anthropic-managed offering, which is separate from Claude on Google-operated Vertex AI.